The `workdir` path given to `EnvironmentWorker` must exist at the moment the worker starts. `EnvironmentWorker` is the SDK worker for self-hosted sandboxes in Claude Managed Agents (beta), and `workdir` is the Python argument for its working directory. A worker serving custom tools might be configured with this argument:

```python
workdir="/workspace"
```

In that case, creating `/workspace` is a step to finish before the worker is launched.